**Q: Spreadsheets and whiteboards in Claude: real? On by default?**

Both exist as beta templates for Claude artifacts, meaning starting points you choose when you create an artifact. Sheets (beta) lets you build spreadsheets with Claude, with formulas that work across tabs, and edit the same cells together. Whiteboards (beta) gives you a shared board for thinking through ideas with Claude.

Whether they are on depends on the plan. Team plans have Sheets and Whiteboards on by default. Enterprise plans keep both off until an owner turns them on, which is done under Templates in Organization settings > Artifacts.